**Q: I've just installed Anthropic's productivity plugin and its memory is empty. Do I have to type in every colleague and project myself, or is there a quicker way to get going?**

There is a command for this. The plugin's memory-management skill describes a bootstrapping step, which is to run:

```
/productivity:start
```

The command initializes the plugin's memory by scanning your chat, calendar, email and documents. It extracts people and projects and starts building the glossary, which is the plugin's record of workplace shorthand, acronyms and internal language. After that, you can add entries by telling Claude "remember this" or "X means Y".